# How to deliver listener notifications and live updates in the email-agent demo

This guide covers the TypeScript `ListenersManager` in the email-agent demo from Anthropic's claude-agent-sdk-demos repository. Listeners are scripts that respond to email events, and the manager loads and runs them.

**1. Pass a notification callback.** The constructor accepts your EmailAPI instance and, optionally, a callback. Leave the callback out and every `context.notify()` call from a listener has no effect.

```typescript
const manager = new ListenersManager(
  emailApi,
  (notification) => console.log(JSON.stringify(notification))
);
await manager.loadAllListeners();
```

**2. Handle the payload.** When a listener calls `context.notify(message, options)`, your callback receives an object with these fields:

- `type`, always `"listener_notification"`
- `listenerId` and `listenerName`, taken from the listener's config
- `priority`, which is `"normal"` unless the options specify another value
- `message`
- `timestamp`, an ISO-format string

**3. Read the current state.** Call `manager.getAllListeners()` for the `ListenerConfig` of everything loaded. To look up a single entry, use `manager.getListener(id)`, which returns a `ListenerModule` (its config plus its handler), or `undefined` if no listener with that ID is loaded.

**4. Follow file edits.**

```typescript
manager.watchListeners((listeners) => {
  console.log(listeners.map((l) => l.id));
});
```

`watchListeners(onChange)` uses `watch` from `fs/promises` on the listeners directory. A change to any file whose name ends in `.ts` makes it reload the whole set through `loadAllListeners()`, not just the edited file, and then hand the fresh list of configs to `onChange`.